**The 30-day default for screen captures**

Within 30 days is the default period in which Anthropic removes captured images of a computer's display from its backend, and the removal happens automatically. It covers all such screenshots unless Anthropic and the customer have agreed on different terms. The images in question come from computer use, the beta feature available to commercial customers on the Anthropic API that lets Claude interpret a screen, move a cursor, click, and input text.